The ClinicalTrials.gov connector for Claude gets its data by querying the RESTful API v2 of ClinicalTrials.gov. That API accesses a PostgreSQL database, which is updated daily with trial registration data submitted by study sponsors. The database stores structured fields for conditions (using MeSH terminology), interventions, locations, eligibility criteria, outcome measures and study design parameters.